`join_status` is a required enum on every row of the consolidated dataset in the claude-for-manufacturing plugin. It takes five values: `matched`, `unmatched`, `normalized`, `duplicate` and `proposed_normalization`. The last marks a row that matches only once a proposed fix, in mismatch classes 2 to 5, is approved. On a yes the row becomes `normalized`. The contract stresses that such a row is not joined until then.